**I assumed you'd only change Claude's thinking settings to get better or cheaper answers. Any other reason?**

Visibility is the other reason, and it comes in two forms. By default, a response omits the text of Claude's thinking, which is the reasoning it does before answering. Adjust that when you want to see how Claude reached an answer, or when you run long agent tasks and your users can't tell what's happening.

To see the reasoning, set `display` to `"summarized"` in the Messages API `thinking` parameter, as in `{"type": "adaptive", "display": "summarized"}`, and each thinking block gets a readable summary. For a short status line while Claude thinks, there are thinking titles.